**Claude API gave me `external_key_validation_failed`. What does it mean, and where do I find out why?**

In the Claude API's External Keys endpoints, `external_key_validation_failed` is an HTTP 400 error meaning that the External Key failed Anthropic's validation, so the request was refused. Look at the error message for the cause: the message gives the reason, if there is one. A reason is therefore not guaranteed, and your handling code shouldn't depend on finding one. This error is separate from `external_key_validation_timed_out`, another HTTP 400, in which Anthropic's validation did not finish in time rather than failing.